How persistent should a Rust client be when a Claude API call fails? Out of the box, the Anthropic Rust SDK sends a request at most three times: the first try and two retries. A program that prefers to see the first failure straight away can build its client with `ClientBuilder::from_env().max_retries(0).build()?`. Where one call deserves more chances, `client.messages().create(params).max_retries(5).await?` raises the count for just that call. Both settings go through `max_retries()`. The SDK is in beta, so minor releases before version 1.0 can include breaking changes.